**Q: I'm building a lookup table for our billing tool. What outcomes can an attempt have under Claude's server-side fallback, and which ones cost money?**

There are four cases to encode for server-side fallback, the beta feature (header `server-side-fallback-2026-07-01`) that retries a refused request on another model:

| Attempt | Billed |
| --- | --- |
| Answered the request | Yes |
| Declined partway through its output | Yes, including output that a non-streaming response leaves out |
| Declined before any output | Only in the billed categories |
| Skipped by sticky routing, or couldn't start | No |

Sticky routing skips the first model on later turns when you keep `fallbacks` in the request. For the third row, your tool needs the decline's category, which is in `trigger.category` on the `fallback` block that follows the attempt. Billed attempts use the prices of the model that ran them.